**Q: A colleague told me viaNexus gets its data from just two or three vendors. Is that right?**

No. viaNexus, the financial data marketplace behind the viaNexus vAST listing in the Claude marketplace, says its data is sourced directly from over 30 institutional data partners, which it calls "premier." It names six of them as examples: EIU, MT Newswires, Aiera, BMLL, ExtractAlpha and IndexOne. The listing ties EIU in particular to global macroeconomic indicators. Both the count of more than 30 partners and the statement that the data comes directly from them are claims made by viaNexus.